**Q: Am I right that libgbm1, libdrm2 and friends are recommended rather than required for the Zoom Meeting SDK on Ubuntu?**

Yes. In the Zoom plugin for Claude, a partner-built plugin in the anthropics/knowledge-work-plugins repository, the Meeting SDK Linux reference files seven packages under "Optional but recommended" for Ubuntu 22/23: libdbus-1-3, libglib2.0-0, libgbm1, libxfixes3, libgl1, libdrm2 and libgssapi-krb5-2. They are kept apart from the X11/XCB libraries, such as libx11-xcb1, which it says the SDK requires. The install command for the recommended set is:

```bash
apt-get install -y --no-install-recommends --no-install-suggests \
    libdbus-1-3 \
    libglib2.0-0 \
    libgbm1 \
    libxfixes3 \
    libgl1 \
    libdrm2 \
    libgssapi-krb5-2
```